**Q: My understanding is that the legal-clinic plugin allows for a longer federal appeal window when the United States is a party. Correct?**

Correct. The federal plausibility bands in the legal-clinic plugin, part of Anthropic's claude-for-legal repository, put a federal civil notice of appeal at about 30 days after judgment entry, citing Federal Rule of Appellate Procedure (FRAP) 4(a)(1)(A). The same row notes 60 days if the US is a party, citing FRAP 4(a)(1)(B).

A plausibility band is a rough window that the `/legal-clinic:deadlines --add` flow uses to flag a student-entered due date for re-check; the skill does not compute the deadline. The FRAP citations are there for the student to recompute against, and they are `[model knowledge — verify]` unless the supervisor has replaced them with a connector-retrieved or user-provided source.